**How do I stop repeating the same directions in every Claude project chat?**

*Each time I start a chat in my project I retype "answer in short bullet points, British spelling." There must be a better way.*

Use project instructions, which tell Claude how to behave and respond. In a classic Claude project, the steps are:

1. Click "Set project instructions."
2. Write how you'd like Claude to behave and respond, such as your note about short bullet points and British spelling.
3. Click "Save instructions."

Claude then uses those instructions for all the chats within that project, so you no longer need to type them at the start of each conversation.